**Searching the wrong page of a PDF**

Hana writes tooling for a grant-writing nonprofit. Her script takes the page numbers from Claude's references to a funder's PDF and opens those pages with PyMuPDF, but it keeps landing one page too late.

Two numbering schemes are in play. A Claude API `page_location` citation, the type returned for PDFs, counts pages from 1, and in the Claude Cookbook's Citations example its `end_page_number` sits one past the last cited page. PyMuPDF, the third-party Python library imported as `fitz`, indexes pages from 0. The notebook subtracts 1 from the start and 2 from the end:

```python
import fitz

doc = fitz.open(pdf_path)
start_page = citation.start_page_number - 1  # 0-based index
end_page = citation.end_page_number - 2

for page_num in range(start_page, end_page + 1):
    page = doc[page_num]
```

A citation with start 1 and end 2 gives indexes 0 and 0, so the loop visits only `doc[0]`, the first page.